**Q: Our pipeline runs `apply` with `-refresh=false`. Anything to watch for when upgrading the Anthropic Terraform provider from 0.1.0 to 0.2.0?**

A: Leave `-refresh=false` off the first `apply` after the upgrade. State written by 0.1.0 doesn't hold the attributes that are new in 0.2.0, and with the flag set, that apply can end with "Provider produced inconsistent result after apply".

If you have already hit that message this way, the change still goes through, and the next plan is clean. The advice concerns the first apply after the upgrade.